**Design note: who sets up, publishes, and maintains a team's Claude design system**

A Claude design system captures a brand's colors, typography, components, and layout patterns. The feature is in beta on Pro, Max, Team, and Enterprise plans. This note covers how responsibility is divided on Team and Enterprise.

**One setup serves the organization.** A designer or brand owner creates the design system once, and the work of everyone else picks it up after that. Design systems must be on for the organization beforehand. Team has it on by default, while Enterprise needs an owner to turn it on in Organization settings > Artifacts.

**Permissions can be narrowed.** On Team and Enterprise plans, an owner may limit who can publish a design system or set the default. Enterprise admins can reserve three actions for specific users: publishing, setting the organization default, and deleting design systems. Design systems themselves are managed in Settings > Design systems.

**Publishing in standalone Claude Design is a deliberate step.** At claude.ai/design, which has its own separate setting, a design system becomes available to the team when its "Published" toggle is turned on. After that, projects created from the Claude Design home screen in the organization use the published design system in place of the default.

**Changes in Claude Design are made by chatting with Claude.** When the brand evolves, the maintainer goes to Claude Design organization settings and clicks "Open" next to the design system. The "Remix" button in the upper right corner opens a chat interface on the left side of the window, where Claude helps make the changes.